Release notes for a desktop photo editor consist of terse bullet points, most with no closing period. The team is adding a "what changed?" assistant and wants each answer tied to the exact bullet that backs it.

The citations feature of the Claude API accepts three document types, and the choice decides how text is divided into citable chunks:

| Type | Chunking | Suited to |
| --- | --- | --- |
| Plain text | Automatic, by sentence | Prose, simple text |
| PDF | Automatic, by sentence | PDF files with text content |
| Custom content | None added | Lists, transcripts, special formatting, more granular citations |

A bulleted changelog is a list, so custom content fits. The developer sends a `document` block whose `source` has `"type": "content"`, puts each bullet in its own text block, and sets `"citations": {"enabled": true}`. The editor's prose tutorials can stay plain text and be split into sentences. This works on the Messages API with any active model, such as `claude-opus-5-6`.